**A remote job picks itself up after a crash**

Saoirse started a long refactor on her team's Linux server from Claude Desktop, in a third-party deployment. The app crashed over lunch and the work ended halfway. She reopened the app, walked into a meeting, and returned to find the job running again.

For third-party deployments, v6.6395.0 (2026-11-17) added an automatic restart for tasks on Linux SSH hosts. If the app closes in a crash, an update or similar, and Claude Code ends mid-task, the app restarts it when it next reaches the host.

The restarted task continues in the saved permission mode, with nobody at the computer. Saoirse should choose a permission mode that she accepts for unattended work. A normal quit prevents the restart, so when she wants a task not to resume, she quits the app normally.